**Scope of Mobile app restriction**

The Mobile app restriction setting, available on Claude Team and Enterprise plans, covers Claude Mobile apps and nothing else. Claude Desktop is unaffected by it, and so is Claude on the web. A member who is blocked from the mobile apps can therefore still open a browser on their phone and sign in to Claude there.